Claude's reply points to a line in a file deep in Marta's project, and she would like to look at that code without opening another window and hunting for the line.

Click to view, added in Claude Code 2.1.335, does this. Clicking a file path in a reply or in a tool row shows the file beside the chat, positioned at the line that was named.

Three conditions must all hold. Claude Code has to be in fullscreen and outside VS Code. The work has to be inside a git repository. The window has to be 110 columns or wider. If Marta's clicks do nothing on her laptop, a narrow terminal is one thing to check: widening it to at least 110 columns meets the width requirement, provided the other two conditions are met as well.